A developer building a contract-summarizing agent for a property management firm notices that long jobs end abruptly. The agent reads lease after lease through tool calls, and when the developer's own token counter trips, the job is killed before any summary appears.

Task budgets on Claude Platform address this. A task budget, available in beta with the header `task-budgets-2026-03-13`, tells Claude how many tokens it has for a full agentic loop, meaning everything it does in response to one user message that carries no tool results. Thinking, tool calls, tool results and output all count toward that figure.

The budget is advisory. A supported model such as `claude-opus-5-6` receives a running countdown and uses it to prioritize work and finish gracefully as tokens are consumed. The developer sets it in the request's `output_config`:

```json
{ "task_budget": { "type": "tokens", "total": 64000 } }
```